Before passing a credential to a contractor, a developer at a sailing-gear shop checks what its one permission allows. The contractor is drawing an org chart of the shop's Claude Enterprise roles and groups, and the developer expects nothing about individual members to be visible.

The credential is a Compliance Access Key with `read:compliance_org_data`, and it reaches beyond Compliance API metadata. Through the Admin API, the same scope reads the organization's plugins and plugin marketplaces, including members' personal plugins and their files. It also reads the organization's connectors and members' connector requests, which is in beta.

These reads identify members. They carry user IDs, and some carry names and email addresses. Whoever holds the key can make those calls, so the developer should decide on sharing with that full reach in mind and keep the `sk-ant-api01-...` secret in a secrets manager.